**Who can turn Claude Approvals on or off**

Claude Approvals, the GitHub pull request check in public beta on Team and Enterprise plans, can be turned on by anyone who can merge a policy file into the default branch, once the prerequisites are met. The policy file holds the repository's approval rules. An Owner or Claude Ship admin of the Claude organization can turn Approvals off for the whole organization. After that, it stays off when a policy file merges.